Your bank login and full account numbers should never be given to anyone, not even Support, when you ask for assistance with Claude's Personal Finance, which is in beta for US users on Pro, Max and Ultra plans. To reach support from Claude on the web, look in the lower left corner for your initials or name, click there, and choose the menu item labeled "Get help."